Crew rosters at a ferry operator are drafted by an internal assistant on Claude Platform, and its maintainer has been asked to sign the organization up for Anthropic's enterprise safeguards but can't find where the agreement lives. The program is Enterprise Frontier Safeguards (EFS), currently in beta, and an eligible organization gets access when an Organization Admin accepts its terms.

The admin opens the Programs page in the Claude Console at platform.claude.com/settings/programs, finds the **Enterprise Frontier Safeguards** card and clicks **Accept terms**. When the card has no such button, the fallback is the Verification Portal at portal.anthropic.com: sign in, select the organization, then click **Accept terms** there. Accepting turns on the Compliance API for the organization and for other eligible organizations linked to the same portal profile. It doesn't turn EFS on for any workspace, which is a later step.